**knock-cli**

knock-cli is one of seven skills in the Knock plugin for Claude, a plugin for building notifications with Knock. The skill gives guidelines for working with the Knock CLI, Knock's command-line interface. As the plugin's claude.com marketplace listing describes it, those guidelines concern using the CLI to manage workflows, templates and other notification resources in a Knock project.